The error code `max_uses_exceeded` tells you that the maximum number of web search tool uses was exceeded in a Claude Messages API turn. The limit comes from the tool's optional `max_uses` parameter, and failed searches count against it. A direct search call over the limit produces a block such as this one, inside an HTTP 200 response:

```json
{
  "type": "web_search_tool_result",
  "tool_use_id": "srvtoolu_a93jad",
  "content": {
    "type": "web_search_tool_result_error",
    "error_code": "max_uses_exceeded"
  }
}
```